Two squads at a car-sharing company, one on TypeScript and one on Go, each launch a container per support session. Both want a shutdown request to end the job cleanly so the agent's latest notes get saved.

In Claude Managed Agents (beta) self-hosted sandboxes, `EnvironmentWorker` installs no signal handlers, so each entrypoint maps SIGTERM and SIGINT to cancellation itself. A cancelled worker still uploads changed memory-store files.

TypeScript aborts a controller:

```typescript
const controller = new AbortController();
process.once("SIGTERM", () => controller.abort());
process.once("SIGINT", () => controller.abort());
await new EnvironmentWorker({ client, workdir: "/workspace", signal: controller.signal }).handleItem();
```

Go cancels a context:

```go
ctx, stop := signal.NotifyContext(ctx, os.Interrupt, syscall.SIGTERM)
defer stop()
environments.NewEnvironmentWorker(client, environments.EnvironmentWorkerOptions{Workdir: "/workspace"}).HandleItem(ctx, environments.HandleItemOptions{})
```

Both calls service a single already-claimed work item without polling, taking the IDs from the forwarded `ANTHROPIC_*` variables and the per-session secret from `ANTHROPIC_WORK_SECRET`.